Priya maintains a Model Context Protocol (MCP) server for her company's ticketing system. Client authors keep asking her how long they can hold on to the tool list before asking again, and she has been answering in a README that nobody's code can read.

The answer belongs in the response itself. MCP proposal SEP-2549, "TTL for List Results" (created 2026-04-09, status Final), adds a time-to-live field, `ttlMs`, which tells a client how many milliseconds a result may be considered fresh. Under that proposal, servers MUST provide `ttlMs` on results from five methods: `tools/list`, `prompts/list`, `resources/list`, `resources/read`, and `resources/templates/list`. Priya therefore adds it to her prompt, resource and template results as well as to her tool list:

```
{ tools: [...], ttlMs: 300000 }
```

The proposal is a historical record of the accepted design, so she checks the current MCP specification for authoritative requirements.